A pub quiz app lets its agent look things up online while writing questions. When it switches to playing against the contestants in the same conversation, looking up answers would spoil the game, so web access has to go off.

In Claude Managed Agents, one `sessions.update()` call on the `idle` session can set a permission policy and disable both web tools. In the toolset entry, `default_config` holds the policy and `configs` holds settings for individual tools. In the Python SDK:

```python
client.beta.sessions.update(
    session.id,
    agent={
        "tools": [
            {
                "type": "agent_toolset_20260401",
                "default_config": {"permission_policy": {"type": "auto"}},
                "configs": [
                    {"name": "web_fetch", "enabled": False},
                    {"name": "web_search", "enabled": False},
                ],
            },
        ],
    },
)
```

The `tools` array is a full replacement, so any other tools the quiz needs belong in it too. Later updates must repeat `default_config` and `configs`, or the policy reverts to `always_allow` and the web tools come back on. Only this session changes.